**Storing both identifiers for a Slack channel managed through Claude Tag**

An inventory of channels built from the Claude Tag API (beta, Claude Enterprise only) is most useful with two columns, because each Slack channel is known by two IDs. One column holds Slack's identifier, read from `slack.channel_id` and starting with `C` or `G`; it is the value for the `slack_channel_id` query parameter. The other holds the identifier the API generated, read from the channel's `id`. That second value goes into `slack_channel_id` in request bodies, comes back under the same name in responses, and carries the prefix `slch_`.